**A pairing session on restyling a button and shipping a Linked billing app**

Two engineers were finishing a settings page for an app that uses Linked billing in Claude Platform OAuth. The page shows the Linked billing button, which shares its design with the Claude sign-in button.

*Tomás:* Our page is dark and the button looks small. Can I recolor it?

*Ren:* Only two things may change: the size, and the choice of light or dark. For dark, add `claude-button-dark` beside the existing class, so the attribute reads `class="claude-button claude-button-dark"`. For size, edit this one line of the button's CSS, and leave the size inside the `font` line alone:

```css
font-size: 0.875rem;
```

*Tomás:* Fine. After that, is our part over?

*Ren:* No. Customers see more than our button. Linked billing shows them an approval page, and there are emails that they see as well. If we don't know what those look like, we can't support anyone who writes in about them.

*Tomás:* And who makes the app available?

*Ren:* We do. Publishing a Linked billing app is up to its developer, and so is changing it or deleting it.

*Tomás:* Then let's publish this afternoon.

*Ren:* Check with the product lead first. Claude Platform OAuth is a Beta Service, which is prerelease software. Endpoints, parameters, and behavior can change during the beta, and it might not be suitable for production use.

Tomás added the dark class, raised the `font-size` value, and opened a ticket for the team to review the approval page and emails before any decision to publish.